A backend engineer sees new work arrive for a session whose pod is still present in the cluster. The work is not given to that pod, and he assumes something is stuck.

`cma-dispatcher` (anthropics/anthropic-cli), the process that hands CMA work items to Kubernetes sandbox pods, never gives a second work item to a pod that already collected one. Such a pod is in one of two states: its `worker` container is still running the first item, or the worker has exited without running another.

The new item is left for the pod that follows the suspend. When the worker exits and the session is still alive, the dispatcher suspends the Sandbox, which deletes the pod and keeps the volume. The pod that starts when the Sandbox resumes collects the new item.